**I built a little probe that sends one Messages API request per workspace after a key alert. How should it classify what comes back?**

For a Claude workspace that uses a customer-managed encryption key (CMEK), sort results into three groups:

| Result | Reading |
| --- | --- |
| `cmek_key_disabled` or `cmek_key_network_blocked` | Your key management service (KMS) refuses Anthropic |
| `cmek_key_unreachable` | Anthropic can't reach your KMS |
| Success | The key works, or it stopped working less than an hour ago |

Don't label that last group "healthy" yet. Requests can keep succeeding for up to 1 hour after a key stops working, so have the probe resend any successful request an hour after `external_key.failed`, the beta organization webhook event for a refused key.